A purchasing manager wants a cheaper second source and suggests telling bidders what the current supplier charges, along with a price to aim for. The supplier-quote-request skill in Claude for Manufacturing keeps what the plant pays today out of the RFQ (request for quote) package. The incumbent's unit price, PO number and totals are read for the buyer's own comparison and belong in the internal notes. Inside the package they would hand every bidder the number to land just under.

A target price is refused, and the skill says why. Four other items also stay internal, outside the package delimiters that mark what a supplier receives: the candidate supplier list, the single-source finding, the missing-items list and the figures block of computed totals.